The cold-start-interview skill in Anthropic's corporate-legal plugin covers four modules (M&A, Board & Secretary, Public Company and Entity Management) and tells Claude not to assume that all of them are active. Claude is to ask first and interview only for the live ones; a deal-only attorney, for example, doesn't need public company governance setup. The same limit applies to seed documents. The diligence request list and issues memo are to be requested only if M&A is active, because a board-only attorney doesn't need to provide diligence documents. The skill lives in the claude-for-legal GitHub repository.